Two or three similar past jobs are enough to price a new one, and even one can serve if it is a close match, though it makes a thin basis. Similarity here means the same kind of work, roughly the same size and the same type of customer. These criteria for choosing comparables come from the pricing method that Anthropic's small-business plugin gives Claude in its proposal-builder skill.